A research lab has analysts on Windows, scientists on Macs, and a simulation group on Linux workstations. The lab's IT lead wants a single Microsoft Entra ID sign-in experience for Claude Desktop on 3P, with everyone choosing a work account from a dialog that the operating system shows.

That experience is brokered sign-in, and it can cover only two of the three groups. It is available on Windows and macOS. It depends on the OS identity broker, the operating system's built-in Microsoft sign-in component: Web Account Manager on Windows, and Intune Company Portal with the Microsoft Enterprise SSO plug-in on macOS. Linux has no OS identity broker. The IT lead can set an auth flow key such as `inferenceGatewayOidcAuthFlow` to `broker` for the analysts and scientists, and should plan on the browser flow for the simulation group.